# Reference: tool names of the [Retiring] Intuit QuickBooks connector

The Claude marketplace listing for [Retiring] Intuit QuickBooks, a connector due to stop working in January 2027, shows 24 tools. Their names follow two styles. Eleven are written with hyphens, and thirteen use underscores and begin with `qbo_`.

## Hyphenated names: analysis and benchmarking

Profit and loss, cash flow and benchmarking each appear twice among these seven names, once with the ending `-quickbooks-account`. The seventh name refers to an industry recommendation.

```
profit-loss-generator
cash-flow-generator
benchmarking-against-industry
profit-loss-quickbooks-account
cash-flow-quickbooks-account
benchmarking-quickbooks-account
industry-recommendation
```

## Hyphenated names: company, profile and import

The remaining four hyphenated names refer to company information, a profile update, a transaction import and the status of an import.

```
company-info
quickbooks-profile-info-update
quickbooks-transaction-import
quickbooks-import-status
```

## The qbo_accounting_ prefix

All six accounting tools continue with the verb `get`. They name the balance sheet, A/R (accounts receivable) aging in summary and in detail, sales summaries by customer and by product, and the product and service list.

```
qbo_accounting_get_balance_sheet
qbo_accounting_get_ar_aging_summary
qbo_accounting_get_ar_aging_detail
qbo_accounting_get_sales_by_customer_summary
qbo_accounting_get_sales_by_product_summary
qbo_accounting_get_product_service_list
```

## The qbo_contact_ and qbo_sales_ prefixes

Two customer tools start with `qbo_contact_`, one to create and one to search. Five invoice tools start with `qbo_sales_`. Four of them end in the singular `invoice`, and the `get` tool ends in the plural `invoices`.

```
qbo_contact_create_customer
qbo_contact_search_customer
qbo_sales_create_invoice
qbo_sales_update_invoice
qbo_sales_delete_invoice
qbo_sales_duplicate_invoice
qbo_sales_get_invoices
```